**My Windows Zoom Video SDK app gets JSON commands as wide strings. I assume I have to convert them to a narrow string before parsing. Is that right?**

Yes, that is how the Zoom plugin in Anthropic's knowledge-work-plugins repository handles messages from the command channel, the SDK's path for custom data between participants. Its `HandleJsonCommand` function narrows the `std::wstring` to a `std::string`, wraps it in a `std::istringstream`, and parses it with `Json::CharReaderBuilder` and `Json::parseFromStream`. Only if parsing succeeds does it branch on the `"type"` field and read from `"data"`.

```cpp
void HandleJsonCommand(const std::wstring& cmd) {
    std::string narrowStr(cmd.begin(), cmd.end());
    
    Json::Value root;
    Json::CharReaderBuilder builder;
    std::istringstream stream(narrowStr);
    
    if (Json::parseFromStream(builder, stream, &root, nullptr)) {
        std::string type = root["type"].asString();
        Json::Value data = root["data"];
        
        if (type == "position") {
            int x = data["x"].asInt();
            int y = data["y"].asInt();
            // Handle position update
        }
    }
}
```